**Digest verification under SEP-2640**

Digest verification is a host duty in SEP-2640, the MCP Skills Extension proposal created 2026-04-23 (status Final). Each file in a skill's `resources` array has a digest, a SHA-256 hash of its raw bytes. A host that retrieves one of those files MUST check the content against that entry's digest. A mismatch has three possible explanations: corruption, tampering, or staleness because the skill was updated after the listing was fetched. The host MUST NOT use the unverified content, whichever explanation applies.